**Q: I'm new to this. What's the general process for getting Claude connected to some company's remote MCP server?**

A remote MCP server is one that a company has deployed to offer services and tools over the MCP protocol, and you reach it from the Claude API through the MCP connector. Getting connected takes three steps:

1. Read the documentation for the particular server you plan to use.
2. Make sure you hold the authentication credentials that it needs.
3. Follow the connection instructions for that server, which come from the company providing it.

For the Claude API side of the setup, Anthropic's MCP connector documentation has more information on using remote MCP servers.